A checklist helps when judging a Claude API speed feature: what gets faster (output tokens per second versus time to first token), which tokens the price applies to, which models are supported and which need a beta header, which platforms offer it, how access works, what it can't be combined with, its rate limits, how it interacts with caching, and what the fallback pattern is. For fast mode, every item on that list is addressed at `https://platform.claude.com/docs/en/build-with-claude/fast-mode.md`.